**Total beginner here! I just found "AI Capabilities and Limitations" on Claude Academy. Does it throw me straight into the main topics, or is there some warm-up first?**

There is an opening section before the main topics. It is called "Getting started", and it has three lessons in this order:

1. "Intro to AI Capabilities and Limitations"
2. "What We Mean by AI"
3. "How AI Gets Its Character"

These are the first three of the 13 lessons in the Claude Academy course. Once you have gone through "How AI Gets Its Character", the course moves on to Next Token Prediction, the first of its four core topic sections.